Bearer tokens issued through OAuth are the authentication method that the beta MCP connector supports for Model Context Protocol (MCP) servers that require it. In a Claude Messages API request, the token is the value of `authorization_token` in the server's definition within `mcp_servers`. When a server does not require a token, the field can be left out.

```json
{
  "type": "url",
  "url": "https://example-server.modelcontextprotocol.io/sse",
  "name": "example-mcp",
  "authorization_token": "YOUR_TOKEN"
}
```